**Q: My guess is that when my own app is the one sharing, I shouldn't subscribe to that share in the Zoom Video SDK on Windows. Is that right, and how do I tell it's mine?**

That matches the `ScreenShareManager` example in the partner-built Zoom plugin in Anthropic's knowledge-work-plugins repository. It skips subscribing to its own share on Start, because the app is the one sending it. To detect the case, it gets the session with `sdk_->getSessionInfo()`, gets the local user with `session->getMyself()`, and compares that pointer with `pUser`, the sharing user passed to `onUserShareStatusChanged`:

```cpp
IZoomVideoSDKSession* session = sdk_->getSessionInfo();
IZoomVideoSDKUser* myself = session ? session->getMyself() : nullptr;
bool isMyShare = (pUser == myself);
```

The `isMyShare` flag is passed to `HandleShareStart`, the handler for `ZoomVideoSDKShareStatus_Start`, which returns immediately when it is true.